After a deploy, a translation agency's project assistant on Claude Opus 5.6 answers every message with a 400. The label for its hosted glossary service comes from an environment variable that nobody set, so the request carries an empty string.

The service is attached through the MCP connector, the beta Messages API feature for remote Model Context Protocol (MCP) servers, and the response's error code is `mcp_server_name_invalid`. On Claude Opus 5.6 and Claude Sonnet 5.6, the API checks server names and rejects one that is empty, is too long, or contains an unsupported character. The error message gives the limits. The check also covers `server_name` in any `mcp_tool_use` block, the record of an MCP tool call, that is sent back as conversation history.

The fix is a short name of ASCII letters, digits, hyphens and underscores, such as `glossary`, used for both `name` in `mcp_servers` and `mcp_server_name` in the `mcp_toolset`.